**The tool-use loop for the Claude memory tool**

The tool-use loop drives an agent that uses the client-side Claude memory tool (`memory_20250818`, beta in the Claude Cookbook tutorial of May 22, 2025). It calls `client.beta.messages.create`, executes each content block whose `type` is `"tool_use"`, appends the results as a `"user"` message and calls the API again. A response with no tool uses ends the loop. In abbreviated Python:

```python
while True:
    response = client.beta.messages.create(
        model=MODEL,
        messages=messages,
        tools=[{"type": "memory_20250818", "name": "memory"}],
        betas=["context-management-2025-06-27"],
        # other arguments omitted
    )
    tool_results = []
    for content in response.content:
        if content.type == "tool_use":
            result = execute_tool_use(content)  # the application's handler
            tool_results.append({...})
    if tool_results:
        messages.append({"role": "user", "content": tool_results})
    else:
        break
```